**Compliance API session endpoints, August 26, 2026**

Session endpoints in the Compliance API are used to retrieve session transcripts. On August 26, 2026, Anthropic moved them out of beta for two products, Cowork and Claude Code. The change did not extend to every product: transcripts of Claude Science and Claude for Microsoft 365 sessions, which the local session endpoints began returning on the same date, were in beta for Claude Enterprise organizations.